**Q: Slack Managed Agents quickstart: what happens on an @mention?**

In the Slack × Claude Managed Agents quickstart (`managed-agents/slack` in anthropics/claude-quickstarts), the mention reaches the bridge server's `/slack/events` route. That route calls `sessions.create` to open a Managed Agents session and attaches routing metadata, the `slack_channel` and `slack_thread_ts` values that say where the answer belongs. It then returns 204. Claude does the work on Anthropic infrastructure and runs until the session is idle. The reply is not part of that 204 response. It travels by a separate path, after a `session.status_idled` event reaches the bridge's `/managed-agents/webhook` route.